Priya runs a small consultancy that builds on the Salesforce Platform, and her team already works in Claude Code. She wants one starting point that covers most of their daily Salesforce work before they add anything more specialized.

The Salesforce Development plugin in the Claude marketplace is meant for that role. Its listing calls it "the foundation plugin for building apps and agents on the Salesforce Platform." According to the listing, it covers metadata authoring, Apex, deploy/retrieve with safety gates, security review and reporting. It also covers discovery of what is installed versus what is available in a Salesforce org, which lets a team see what an org already has. Priya's developers install the plugin, open a Salesforce DX project in Claude Code, and describe what they want to build in natural language.